**Colors and logo of the "Link your Claude organization" button**

Anthropic's specification for the "Link your Claude organization" button goes beyond HTML and CSS: it also gives the button's colors and its logo. All four items appear in the Claude Platform OAuth apps documentation. The button is part of Linked billing, in which a customer's Claude organization approves an app and is billed for Claude API requests from it. Because Claude Platform OAuth is a Beta Service, endpoints, parameters and behavior may change during the beta, and it might not be fit for production use.